Two support tickets reach the maintainer of an accounting firm's chat lookup page on the same day. One chat appears with no title and hollow messages. Another cannot be found at all. Both were deleted, but in different ways.

The Compliance API for Claude Enterprise still lists a chat that its user deleted in claude.ai. That entry has `deleted_at` populated and an empty `name`, and its messages are returned without their content. This explains the first ticket.

A hard-deleted chat is not retrievable. Hard deletion happens through the Compliance API itself or after the organization's retention window expires, which explains the second ticket.

Apart from deletion, chat, file and project content is retained for as long as the organization's retention policy allows. The page should show a distinct state for each case.